**Q: How do I tell whether my Claude API workload needs any of this long-loop machinery at all?**

A: Look at its cost profile for two things together: deep agent loops, and bulky results that accumulate as the loop goes on. Agent-loop hygiene exists to keep such loops from compounding in cost. It covers context editing (clearing old tool uses or thinking), compaction (server-side summarize-and-continue), client-side pruning (collapsing tool results to one-line extracts) and subagents (nested loops that return one line). A research agent that gathers large results over many turns is a candidate. An order-lookup bot that calls a tool or two and replies is not: short loops never trigger these mechanisms, so the added machinery is pure overhead there.